**Do I have to trigger a 400 to learn whether a model handles async tools?**

*Current approach: send a request with the wait tool, catch the error, fall back. Feels crude. Hardcoding model IDs goes stale. Better option?*

On the Claude API there is one. Look the model up in the Models API and read its `capabilities.async_tools.supported` value before you send anything to the Messages API. It tells you whether the model supports async tools, the feature that lets you answer a slow call with `status: "running"` and send the result later.

The published list of supported models starts at Claude Opus 4.8, and this value is the way to check a model that is newer than that list. When a model isn't supported, leave out the wait tool, running results and late results.